The Ultra plan includes $200 in monthly API credits for the Claude Platform, compared with $100 on the Max plan. These credits pay for building apps and agents with the Claude API through a linked Claude Console organization. When a Max subscriber upgrades to Ultra, a prorated amount of credit is granted right away. From then on, each billing cycle brings the full $200.